**I'm new to this. Once I've chosen a sync mode and set up the OAuth app, how do my articles actually get into Zoom Virtual Agent?**

Two steps handle that in the "Virtual Agent Knowledge Base Sync Pipeline", a use case in the partner-built Zoom plugin for Claude in the GitHub repository anthropics/knowledge-work-plugins. Step three pulls the content from your external source and transforms it to the knowledge base (KB) article schema. Step four upserts articles, tags and categories into the Virtual Agent knowledge base, where upserting means adding an item that is new or updating one that already exists. Both come after the sync mode has been decided and the S2S OAuth app has been configured with its required scopes.